Reversia, a Shopify translation platform built on Claude, is used by more than 100 brands, according to Anthropic's case study of the company. The same case study says the platform supports 110+ languages, a range that includes regional variants. Reversia applies no per-language surcharge, so a merchant is not billed an extra fee for each language added to a store.